**Glob patterns in a Claude Code rule's `paths` field**

The `paths` frontmatter field of a Claude Code rule takes glob patterns, each relative to the rule's base directory (for project rules, the directory containing the `.claude` folder).

| Pattern | Matches |
| - | - |
| `**/*.ts` | `.ts` files anywhere under the base directory |
| `*.md` | `.md` files anywhere under the base directory |
| `src/**/*` | All files under `src/` |
| `/*.md` | `.md` files directly in the base directory only |
| `src/components/*.tsx` | `.tsx` files directly in `src/components/`, not in subfolders |

Note that `*.md` reaches into subfolders, while `/*.md` does not.